# Design note: a predictable batch worker on the Claude Agent SDK for Python

**Goal.** A worker runs the same agent job on several machines. The SDK starts the `claude` CLI as a subprocess, and each run should see the same MCP servers and network rules and leave no process behind.

**MCP servers.** The worker sets `strict_mcp_config=True`, an option that version 0.1.74 added to `ClaudeAgentOptions`. The CLI then skips project, user and global MCP configurations, and the servers in `mcp_servers` are the complete set.

**Skills.** An early draft used `skills=["plugin:*"]`. Version 0.2.129 made wildcard names raise `ValueError` at connect time, and `skills=["*"]` fails the same way. The supported replacements are `skills="all"` or a `Skill(...)` rule in `allowed_tools`. The worker takes the first.

```python
from claude_agent_sdk import ClaudeAgentOptions

def build_options(servers):
    return ClaudeAgentOptions(
        mcp_servers=servers,
        strict_mcp_config=True,
        skills="all",
    )
```

**Network access.** Sandbox network settings are described by `SandboxNetworkConfig`. Version 0.1.71 gave it four more fields: `allowedDomains`, `deniedDomains`, `allowManagedDomainsOnly` and `allowMachLookup`. The additions matched the TypeScript schema and let Python code configure network allowlists with proper type hints. The names are camelCase even in Python.

**Shutdown.** Version 0.1.74 registered an atexit handler that terminates any live CLI subprocess when the parent process exits, which prevents orphaned `claude` processes from leaking.

**Version floor.** The MCP, network and shutdown features all exist from 0.1.74 onward, and `skills="all"` dates from 0.1.62.